**Working on something else while a desktop is being organized**

Sorting an entire desktop is not quick, and you don't have to wait for it to finish before giving Claude other work. You can begin a second task while the first continues. To know when the organizing job wants your input, watch for a change in the dot or icon next to it. Both the option to start another task and that indicator are in the Claude Desktop sidebar.